**cosign version, registry address and digest**

Running cosign older than version 3, pointing it somewhere other than the public `us-docker.pkg.dev` address, or using a digest that differs from the MCP tunnel releases list are the mistakes to look for before escalating one particular failure in Claude Enterprise. Correct whichever applies and verify a second time. If the result repeats, keep the Helm chart or image out of use and ask your Anthropic account team. The failure in question is `no signatures found`.